**Find the bugs: a Claude Managed Agents client with four faults (TypeScript)**

This client mounts a file and runs a custom tool, `linear_graphql`, on the host with the host's own Linear credentials. Read it before looking at the answers.

```ts
const session = await client.beta.sessions.create({
  /* ... */
  resources: [{ type: 'file', file_id: uploaded.id, mount_path: 'data.csv' }],
})
await client.beta.sessions.events.send(session.id, {
  events: [{ type: 'user.message', content: [{ type: 'text', text: 'Hello' }] }],
})
const stream = await client.beta.sessions.events.stream(session.id)
for await (const event of stream) {
  if (event.type === 'agent.custom_tool_use' && event.name === 'linear_graphql') {
    const result = await linear.request(event.input.query, event.input.vars)
    await client.beta.sessions.events.send(session.id, {
      events: [{
        type: 'user.custom_tool_result',
        custom_tool_use_id: session.id,
        content: [{ type: 'text', text: JSON.stringify(result) }],
      }],
    })
  }
}
```

**Answers**

1. `mount_path` has to be absolute, so it should read `'/data.csv'`. Passing `uploaded.id` as `file_id` is correct, since that field takes the uploaded file's ID.
2. The message goes out before the stream is open. The agent can handle it and emit its earliest events while nothing is attached, and the client loses them. Swap the two calls so that `stream()` always comes first.
3. The condition ignores the permission verdict. Add `&& event.evaluated_permission === 'allow'` so that `linear.request` runs only for allowed calls. Events evaluated as `ask` or `deny` fall outside this branch and need separate handling.
4. `custom_tool_use_id` must be `event.id`, the ID of the `agent.custom_tool_use` event being answered. The session ID belongs only in the first argument of `events.send`.

The rest of the result event is right: its type is `user.custom_tool_result`, and the output travels as a `text` block holding `JSON.stringify(result)`.